A recipe planning app quits as soon as the agent goes quiet, leaving the grocery-order tool unanswered. In Claude Managed Agents, an idle session is not always a finished turn, so the stop reason must be checked. The Python reference tool loop (`anthropic` 2.19.0+, Python 3.11+) keeps a `done` flag:

```python
match event.type:
    case "session.status_idle":
        done = event.stop_reason.type != "requires_action"
        if done:
            calls.clear()
    case "session.status_running" | "user.message" | "user.define_outcome":
        done = False
    case "session.status_terminated" | "session.deleted":
        calls.clear()
```

An idle event with `requires_action` leaves the turn open, and the loop continues answering calls. Any other stop reason finishes the turn and empties `calls`, the dictionary of tracked tool calls. A running status, a new user message or a `user.define_outcome` event sets the flag back to false. Termination or deletion of the session also clears the calls.